`BatchCreateParams.Request.Params.builder()` builds the per-request settings for a Claude Message Batches API batch in the Anthropic Java SDK. It has the same methods as the `MessageCreateParams` builder: `.model()`, `.maxTokens()`, `.addUserMessage()` and `.addTool()`. The two types are not interchangeable, though. `.params(...)` on `BatchCreateParams.Request.Builder` takes only `BatchCreateParams.Request.Params`, and a `MessageCreateParams` object cannot be passed to it.

```java
BatchCreateParams.Request.Params params = BatchCreateParams.Request.Params.builder()
    .model("claude-opus-5-6")
    .maxTokens(16000L)
    .addUserMessage("Translate this paragraph into French")
    .build();
```